**Telling a refused turn from a finished one**

A turn that ends on Claude Managed Agents (beta) may have completed normally or been refused, and a refusal with no details can resemble a normal ending. Handling refusals is one of the steps to complete before moving an agent to a new model. When `session.status_idle` arrives, inspect two fields: `stop_details` and `stop_reason` (`stopDetails` and `stopReason` in Java and PHP, `StopDetails` and `StopReason` in C# and Go). The turn counts as refused when either field's type is `refusal`.